**One configuration entry stops a release from starting**

Your configuration for self-hosted Claude Managed Agents can contain a setting that doesn't exist in the release you're bringing up. The log identifies the offending entry by name, in a form such as `'server' has invalid keys: {setting}`. The remedy has two parts: remove the named setting, then issue the same command again. For any message containing `has invalid keys` on a Kubernetes deployment, open the server values file and look beneath `server.config`.